Tomás maintains a large monorepo and wants Claude Code to migrate several hundred files to a new logging style. He has no idea how much of his plan the job will eat, and he doesn't want to find out halfway through.

A Claude Code dynamic workflow suits the migration: Claude writes a script that coordinates many subagents, and a runtime executes it in the background. To gauge the spend before the full job, Tomás should run the workflow on a small slice first, for example a single directory. Someone with a research task would try a narrow question instead. If the trial or the full run looks too expensive, he can open the `/workflows` view and stop it at any time. Stopping usually keeps the work that has already completed, though that is not guaranteed in every case.